An integration that removes a Zoom webinar's poll, edits its survey or changes the status of its live stream calls three endpoints, each tied to its own OAuth scope. The granular-scopes reference in the Zoom plugin from Anthropic's knowledge-work-plugins repository records them as follows, with `:admin` and `:master` suffixed forms listed alongside:

```
Delete a webinar poll       webinar:delete:poll
Update a webinar survey     webinar:update:survey
Update live stream status   webinar:update:livestream_status
```